**Troubleshooting: Claude Code is using the wrong account on a Pro, Max, or Ultra plan**

These entries cover individual Claude Pro, Max, and Ultra subscribers who use Claude Code, Anthropic's coding tool for the terminal and supported IDEs.

**Symptom: Claude Code is signed in to a Claude Console pay-as-you-go (PAYG) account.**
Run `/login` from within Claude Code and sign in with the same credentials you use for Claude. With an active subscription, this switches Claude Code to your plan.

**Symptom: The option to authenticate with your preferred account doesn't appear.**
Update Claude Code in this order:

1. End the active session completely with the `/logout` command.
2. Run `claude update`.
3. Restart the terminal completely so that the change takes effect.
4. Run `claude` and select the correct account.

**Symptom: You see API usage charges even though you have a subscription.**
Check whether an `ANTHROPIC_API_KEY` environment variable is set on your system. When it is, Claude Code authenticates with that key instead of your Claude subscription, so the work produces API usage charges and doesn't draw on the plan's included usage. This behavior holds for Pro, Max, Ultra, Team, and Enterprise subscriptions alike.

**Symptom: Claude Code offers API credits at your limit, and you never want that prompt.**
Sign out and back in from the terminal:

```
claude logout
claude login
```

Authenticate with only your Pro, Max, or Ultra credentials, and add no Claude Console credentials during login. Claude Code then uses only your plan allocation and won't prompt you to use API credits when you reach your limits.